**Why HKCU policy may be missing from Claude Code on WSL**

If policy stored in the Windows HKCU registry isn't reaching Claude Code on WSL even though HKLM policy is, check whether HKCU has opted in. Two conditions have to hold. First, an admin-controlled Windows source must turn on the Windows policy chain for WSL. Second, the HKCU policy must carry the same key with the value `true`. The key for both conditions is `wslInheritsWindowsSettings`:

```json
{"wslInheritsWindowsSettings": true}
```